**Core Maintainer privileges in MCP**

A Core Maintainer of the Model Context Protocol (MCP) project votes on SEPs (Specification Enhancement Proposals) and on governance matters. Core Maintainers approve new Maintainers, breaking changes and major specification revisions. The role carries administrative rights on all MCP repositories, and its holders are listed in `MAINTAINERS.md` in the `modelcontextprotocol/modelcontextprotocol` repository on GitHub.